**Telling apart the causes of a missing Claude CLI in VS Code on Windows**

Three situations can lead the Claude Code VS Code extension to report `Could not locate the Claude CLI on PATH`: the install directory is absent from PATH, the entry exists only through the PowerShell profile, or VS Code hasn't yet seen a PATH change. One test separates the first case from the other two. An empty result means the directory must be added, while a printed location points to the profile or the unseen change. The test is running `where.exe claude` in a fresh PowerShell window outside VS Code.